Priya manages reporting for a regional grocery chain. Her team keeps sales files in Amazon's cloud, and she wants to know whether Claude has an add-on for the everyday work of storing that data, reshaping it and analyzing it. A colleague tells her to look in the Claude plugin marketplace.

The entry that matches her need is AWS Data Analytics, a plugin listed at claude.com/marketplace/plugins/aws-data-analytics. Its listing sums it up in one line: "Data lake, analytics, and ETL workflows with S3 Tables, AWS Glue, and Athena." ETL stands for extract, transform and load.

That summary lines up with Priya's three tasks. Storing the files is data lake work, reshaping them is ETL, and reporting on them is analytics. Before going further, she can check the three named services, S3 Tables, AWS Glue and Athena, against the ones her team already runs.